**Q: I tested `"decision": "block"` on an Elicitation hook a while back and Claude Code paid no attention to it. So it just isn't supported for that event, right?**

That conclusion is out of date. Claude Code ignored a top-level `decision` from `Elicitation` and `ElicitationResult` hooks from v2.1.105 until the fix in v2.1.284, so a test on a version in that range would have shown no effect. `Elicitation` hooks run when an MCP server requests user input, and `ElicitationResult` hooks run after the user responds.

With the v2.1.284 fix, a top-level `"decision": "block"` from an `Elicitation` hook declines the request and overrides an `action` in the same output. The MCP server receives the same `decline` as for `"action": "decline"`.